**Q: I installed the marketing plugin from anthropics/knowledge-work-plugins. The draft-content skill only runs if I type the slash command, correct?**

A: No, it has two triggers. One is running `/draft-content`, whose argument hint is "<content type and topic>", so you follow the command with the kind of content you want and its subject:

```
/draft-content blog post about our spring product launch
```

The other trigger is an ordinary request. The skill also applies when you ask Claude to draft, write or create marketing content, with no command typed. A plain sentence asking for an email newsletter or a press release fits that trigger.